Before a Java program can send anything to the Claude API, it needs a client object and the classes that describe messages. With the Anthropic Java SDK, the request parameters, the model constants and the response come from the package `com.anthropic.models.messages`, as `MessageCreateParams`, `Model` and `Message` respectively. The client comes from a no-argument static method on a class in `com.anthropic.client.okhttp`, and that method is `AnthropicOkHttpClient.fromEnv()`.

```java
import com.anthropic.client.okhttp.AnthropicOkHttpClient;

static void main() {
    var client = AnthropicOkHttpClient.fromEnv();
}
```